**How do I pick the OCSF `activity_id` and `type_uid` for a Compliance API attestation event, and what if a value I haven't seen shows up?**

Look at the `action` field of the `org_security_control_attestation_updated` activity. The mapping to the Open Cybersecurity Schema Framework (OCSF) 1.6.0 translates it as follows:

| `action` | `activity_id` | `type_uid` |
| --- | --- | --- |
| `attested` | `1` (Create) | `300401` |
| `changed` | `3` (Update) | `300403` |
| `renewed` | `3` (Update) | `300403` |
| `cleared` | `4` (Delete) | `300404` |
| `lapsed` | `11` (Deactivate) | `300411` |
| Any other value | `99` (Other) | `300499` |

An unfamiliar value falls into the last row. In that case, also set `activity_name` to the `action` value itself.